A tester at an online tutoring company is checking a Mac app that should drop students into a live lesson on Zoom. The app needs to know which meeting to open, and he wonders what value tells it that. In the Zoom plugin from Anthropic's knowledge-work-plugins repository, the macOS Meeting SDK reference calls this value `ZOOM_MEETING_NUMBER` and describes it as the meeting identifier. It is listed as needed for joining a meeting and for starting one, so it matters whether the app acts for a student or for the tutor who hosts.

The reference gives three places to find the number: the Zoom invite, the web portal, or the Meetings API. For a manual test he can take it from the invite for the lesson and set `ZOOM_MEETING_NUMBER` to it.